The same screen-driving agent, which fills in a legacy library catalog program, is deployed twice: once on Amazon Bedrock and once on the Claude API. After the upgrade to Claude Fable 5.2, only the Claude API copy fails with a 400 error.

The cause is the computer use tool declaration. A `tools` entry of type `computer_20251124` returns a 400 error on Claude Fable 5.2 on every platform except Amazon Bedrock, although Claude Fable 5 accepts it with its beta header. For the Claude API deployment, and any other platform besides Amazon Bedrock, declare the `computer_toolset_20260801` toolset instead. The agent loop also has to be updated for the toolset, so the change is more than a renamed string. Teams moving from Claude Mythos 5 to Claude Mythos 5.2 make the same change.